"Don't guess field names" is a rule that the CLAUDE.md file of the Slack × Claude Managed Agents quickstart (anthropics/claude-quickstarts) gives Claude for writing or editing SDK calls. To follow it during setup or debugging, Claude begins by loading a complete Managed Agents API reference: agents, sessions, environments, events, webhooks, outcomes, multiagent, vaults and memory stores. Precise request shapes come from documents matching `shared/managed-agents-*.md`. The reference and those documents belong to the `/claude-api` skill, which Claude invokes before any other step.